**Troubleshooting: an unknown `StructuredOutput` tool call in a Claude Agent SDK stream**

*Symptom.* The messages from `query()` include a call to a tool named `StructuredOutput`. Nobody on the project wrote such a tool. Sometimes it shows up more than once in a single query.

*Cause.* The application asked for structured output by setting `outputFormat` (TypeScript) or `output_format` (Python) to a JSON Schema. With that option set, Claude Code puts the `StructuredOutput` tool into the session, and the agent delivers its answer by calling it. The call is expected behavior.

*How to confirm.* Open the system init message and look at its `tools` array. `StructuredOutput` is listed there when structured outputs are enabled.

*What a normal call looks like.* Every call consists of two blocks:

- a `tool_use` block with the name `StructuredOutput`, whose input is the object the agent built for the schema
- a `tool_result` block with the text `Structured output provided successfully`

*Why it repeats.* If the object fails to match the schema, the `tool_result` does not report success. It has `is_error: true`, and the agent calls `StructuredOutput` again with another attempt. Several calls in one query's stream therefore show the agent retrying after mismatches.

*What to do.* Nothing needs to be removed from the configuration. Take the final data from `structured_output` on the result message, since that is the validated copy. When no attempt succeeds, the result has the subtype `error_max_structured_output_retries`.